A solar-panel installer's developer knows that her Claude support prompt needs about five sample conversations but is staring at a blank file, unsure which questions to pick. The set in Anthropic's car insurance chatbot example (Python, Claude Opus 5.6) works as a checklist, since its five exchanges each handle a different request:

1. A product the company does not offer (commercial insurance).
2. Business hours.
3. What car insurance includes.
4. Electric car insurance.
5. A request for a quote.

Samples are meant to represent the ideal customer interaction and may include guardrails and tool calls; the first item shows a polite refusal, and the last prepares for a quoting tool. Translated to solar, the list could become a request for wind turbines, office hours, rooftop systems, battery add-ons and a price estimate, all stored in one `EXAMPLES` string.